**`fallbacks`: `"default"` or a named model, and who sets the speed**

`fallbacks: "default"` leaves no entry able to set `speed` in Claude API server-side fallback, the feature that retries a refused request on another model. Speed control comes from naming the fallback models yourself. Each named entry can then carry a `speed` that overrides whatever the attempt would have taken from the request. An entry such as `{"model": "claude-opus-4-8", "speed": "standard"}` runs at standard speed even when the request set `speed: "fast"`.